**What goes in which field**

Lucía, new to the Claude Agent SDK, is writing her first helper agent and has put the same paragraph in two fields because both seemed to ask what the agent does. She also can't tell where its permissions and model choice belong.

Her helper is a subagent, a separate agent instance that the main agent spawns, and four fields of its definition each have a distinct job:

- `description` tells Claude when to use the subagent.
- `prompt` defines the subagent's behavior and expertise.
- `tools` restricts what it can do.
- `model` overrides the default model for that subagent, for example `"sonnet"`.

`description` and `prompt` are required, while the other two are optional. In Python, her corrected version reads:

```python
AgentDefinition(
    description="Use for quality, security, and maintainability reviews.",
    prompt="You are a code review specialist. Suggest specific improvements.",
    tools=["Read", "Grep", "Glob"],
    model="sonnet",
)
```